**`CLAUDE_CODE_DISABLE_THINKING` in Claude Code**

`CLAUDE_CODE_DISABLE_THINKING` set to `1` makes Claude Code leave the `thinking` parameter out of API requests for the main conversation's turns, subagent turns and the compaction summary. It is a compatibility option for proxies and gateways that reject the parameter. Omitting the parameter does not guarantee that thinking stops, since a model that thinks by default may still think. For explicitly disabling extended thinking on the Anthropic API, `MAX_THINKING_TOKENS=0` is the variable to use instead.

```bash
export CLAUDE_CODE_DISABLE_THINKING=1
claude
```